# Worked example: looking into one RBAC Role with the Claude API

A developer holds the ID of one RBAC Role in an organization and wants to learn two things: what the role is and what it grants. In the Claude API's organization endpoints, an RBAC Role is a role that can be retrieved by ID and that grants permissions. Each question has its own GET request.

**First question: what is this role?** The operation is Get RBAC Role, whose purpose is to retrieve an RBAC Role by ID. The developer writes the known ID where `{rbac_role_id}` stands in this path:

```http
GET /v1/organizations/rbac_roles/{rbac_role_id}
```

**Second question: what does it grant?** For this the developer keeps the same path and the same ID and appends `/permissions`. The operation is named List RBAC Role Permissions, and it lists the permissions granted by that role:

```http
GET /v1/organizations/rbac_roles/{rbac_role_id}/permissions
```

Only the final segment separates the two requests. Without it the request retrieves the role, and with it the request lists the role's permissions.

**A type name to recognize.** While reading the RBAC Roles reference, the developer also meets `RBACRoleSource`, under the heading RBAC Role Source. That type has two alternatives, `RBACRoleSourceBuiltIn` and `RBACRoleSourceCustom`, and a value of the type is one or the other. Both variant names begin with the name of the type and add an ending, `BuiltIn` in one case and `Custom` in the other.